**New to latency work. If I stack every speed trick for Claude (shorter prompts, lower effort, smaller model, no thinking), won't the really slow tasks disappear too?**

Nothing in that list puts a bound on them. Trimming input tokens, changing effort, selecting a model and turning thinking off shorten the typical task and its p90, the time that 90% of tasks finish within. The slowest tasks, measured at p99, are bounded by a different group of levers: limits, retries and hedges. Don't pick one blindly. Which of them fits depends on why your slow Claude API tasks are slow, so look at those tasks and find the cause first, then choose the lever that addresses it.